# Planning checklist: choices to make before the first request of a Claude message thread

A message thread (beta, header `message-threads-2026-08-12`) holds a Messages API conversation on the server. It begins with a create request and grows through continue requests that carry only new messages:

```json
"thread": {"type": "create"}
```

```json
"thread": {"type": "continue", "previous_message_id": "<previous id>"}
```

Three questions are best answered before the first of these goes out.

**1. Will the thread use server-side fallback?** Threads can use this feature, which lets another model answer for the requested one, on the Claude API. Send `fallbacks` with every request of the thread, or never send it. You may adjust its value as the thread goes on. A continue request that adds the parameter or drops it fails with a 400 error, code `thread_fingerprint_mismatch`.

**2. What happens when the conversation gets long?** Threads only grow at the end, and stored turns can't be exchanged for a summary. Shortening a conversation therefore means opening a new thread that starts from a summary.

**3. Who writes that summary?**

| Option | Availability with threads | What you send |
|---|---|---|
| Your code | Every model and platform that supports threads | The summary as an ordinary message in a new create request, with `system` and `tools`; no extra beta header |
| The API, at a token threshold | Claude API, Claude Platform on AWS, Claude in Microsoft Foundry | The one form of the `compact_20260112` edit that a thread accepts |
| Compaction on demand | Not available | Not applicable |

An agent that must behave the same way on all thread platforms, including Claude Models on Google Cloud (Anthropic managed), is served by the first row.